Lane reduction, meaning fewer workers running in parallel, is one way to cut input cost in a multi-agent system on the Claude API. Workers with slightly different prompts each write their own prompt cache entry. Running fewer lanes over a byte-identical shared prefix converts those cache writes into cache reads. One worker making N sequential passes has the same effect. Both options apply when input cost dominates the workload.